**Default enforcement of the preserved-thinking check**

The preserved-thinking check on the Claude API compares each thinking block with the conversation that produced it, and a request field taking `drop_block` or `error` opts into enforcement. A request that leaves the field unset can get no dropped blocks and no 400 despite edited history. Some models enforce the check by default: the 5.6 models, Claude Fable 5.2, Claude Mythos 5.2 and, on the Claude API, Vertex and Foundry, Claude Mythos 5.1. With those models, a request that sends the beta header alone still gets the 400.